Two colleagues in a legal department have separate requests. The contracts attorney wants the team's stance updated on how suppliers must announce a model swap. The attorney who writes assessments wants her reports to present their parts in a different order.

Both settings live in the practice profile of the `ai-governance-legal` plugin from Anthropic's anthropics/claude-for-legal repository, in different groups. Vendor AI governance holds the positions in the team's vendor AI playbook, including training-on-data, liability and model-change notice. Impact assessment house style sets the section order, risk scoring format and stakeholder framing of an AI impact assessment (AIA).

Each group can be edited through `/ai-governance-legal:customize`. The contracts attorney picks vendor AI governance to revise model-change notice, and the other attorney picks impact assessment house style to revise section order.